**30-day data retention as a prerequisite for Claude Fable 5.2**

Claude Fable 5.2 requires 30-day data retention. It isn't available under a legacy zero data retention (Legacy ZDR) arrangement unless Anthropic expressly authorizes it, whereas Claude Opus 5 is available under Legacy ZDR. An organization on Legacy ZDR that migrates from Claude Opus 5 should therefore settle retention ahead of every other step. It has two routes: enable 30-day retention for the workspace, or confirm eligibility with its Anthropic account team.